**I want to decide what happens between every model call**

*Experienced dev. My agent has its own orchestration logic, and I want to inspect and shape each request to Claude myself. Since it's an agent, should I be using Claude Managed Agents?*

Building an agent doesn't automatically point to Managed Agents. Anthropic offers two ways to build with Claude, and your description fits the Messages API. It gives direct model prompting access, which makes it the better choice for custom agent loops and fine-grained control. You assemble `messages`, send the request, read the response and choose the next step in your own code.

Claude Managed Agents takes a different approach: it is a pre-built, configurable agent harness running in managed infrastructure, and it is best for long-running tasks and asynchronous work.